**Discovery extraction in the proposal-builder skill**

Anthropic's Small Business plugin, published in the anthropics/knowledge-work-plugins repository on GitHub, includes a skill called proposal-builder. One step of that skill is discovery extraction: turning whatever the business owner learned about a job into an organized summary. The skill's reference file, `discovery_extraction.md`, starts from the premise that discovery arrives in whatever form the owner could capture between jobs. A call transcript, a voice memo, a set of photos, a plan sheet and an RFP each count as a normal input, not a degraded one.

The inputs vary, but the output does not. The step always produces the same nine lines:

```
Customer:      <who, and who signs>
Wants:         <the job, in their words>
Scope, clear:  <what is definitely in>
Scope, fuzzy:  <what is implied but not stated>
Constraints:   <access, timing, code, site conditions>
Out of scope:  <anything explicitly excluded>
Dates:         <deadlines, start windows>
Budget signal: <anything said about money>
Gaps:          <what is missing and would change the price>
```

Eight of these lines describe the job. The ninth, Gaps, describes what could go wrong, and the reference identifies it as the line that protects the owner. It holds the missing information that would change the price.

Among the input types, the reference calls call and meeting transcripts the richest. It instructs Claude to read a transcript in full, on the grounds that the useful details usually sit in the middle of the conversation and not in the summary.